The built-in browser in Claude Cowork, which Claude uses to work on websites from the Claude desktop app, became available on Enterprise plans on August 26, 2026. From that day, Enterprise admins could turn it on for their organization. The place where admins manage it is Organization settings → Cowork → Built-in browser.